Ignoring the events a client does not care about takes no extra code in Python. While dynamic workflow runs progress in Claude Managed Agents (beta), any event whose type matches no `case` is skipped, including `workflow_run.error`, which does not finish a run. The dispatch is `match event.type:`, placed in a `for` over the stream that `client.beta.sessions.events.stream(session.id)` opens in a `with` block, after the task (`task`, the request text) is sent there. A skeleton with just one branch:

```python
with client.beta.sessions.events.stream(session.id) as stream:
    client.beta.sessions.events.send(
        session.id,
        events=[{"type": "user.message", "content": [{"type": "text", "text": task}]}],
    )
    for event in stream:
        match event.type:
            case "session.status_terminated":
                break
```